Read-only access to environments on Claude Models on Google Cloud (Anthropic managed) is available with the Claude Viewer role (`roles/claude.viewer`), through `environments.get` and `environments.list`. Creating, changing, archiving or deleting an environment, or processing its work items, calls for Claude User (`roles/claude.user`) or Claude Admin (`roles/claude.admin`). Those Google Cloud IAM roles add `environments.create`, `environments.update`, `environments.archive`, `environments.delete` and `environments.processWork`.